**A renewal job that adds the new and retires the old**

Kofi writes infrastructure automation in Rust. His renewal job has to attach a fresh credential to one of his team's tunnels on Claude Platform and then put the previous one away, and his first draft assumed a DELETE request for the second step. The Anthropic Rust SDK manages these credentials, a tunnel's certificates, through the beta resource `client.beta().tunnels().certificates()`. It has no delete method, so the job archives the old certificate.

Every path sits under `/v1/tunnels/{tunnel_id}/certificates`. `create(CertificateCreateParams)` is a POST to that path, and `list(CertificateListParams)` is a GET on it. `retrieve(CertificateRetrieveParams)` sends `GET /v1/tunnels/{tunnel_id}/certificates/{certificate_id}`, and `archive(CertificateArchiveParams)` sends `POST /v1/tunnels/{tunnel_id}/certificates/{certificate_id}/archive`. Awaiting `list` returns a page, `Page<BetaTunnelCertificate>`; the other three return one `BetaTunnelCertificate`.

```rust
let certs = client.beta().tunnels().certificates();
certs.create(create_params).await; // CertificateCreateParams
```